Deciding whether to file a comment on a proposed rule depends on knowing the deadline and who makes the call. Anthropic's regulatory-legal plugin (claude-for-legal repository) logs comment deadlines automatically for NPRMs, or proposed rules, from regulators on the user's watchlist. Flagging them for a filing decision is opt-in during `/regulatory-legal:cold-start-interview`; agreeing turns on the comment-tracker and stores a default decision owner:

```markdown
**Comment tracking:** [Enabled / Disabled]
**Default comment decision owner:** [name]
```

These settings feed `/regulatory-legal:comments`, the calendar that raises decisions as comment windows open.